**Q: A teammate says the Claude Agent SDK for TypeScript only accepts zod 3, so we can't move to zod 4. True?**

That information is out of date. The Claude Agent SDK for TypeScript added zod `^3.24.1` as a peer dependency in version 0.1.10, which is probably where the belief comes from. A peer dependency is a package that your own project supplies alongside the SDK.

Version 0.1.71 then added zod `^4.0.0` as a peer dependency option in addition to `^3.24.1`. That release widened the choice and did not replace the older range: either one was accepted. If your SDK version falls between 0.1.10 and 0.1.71, upgrade the SDK to at least 0.1.71 before moving to zod 4.